**If I strip `tool_reference` blocks from a late result to clear the 400, Claude never sees them. Must I drop async tools altogether to deliver them?**

You're right that Claude doesn't receive blocks removed from a progress update or late result, but only that one call needs to change. On the Claude Messages API, turn it into an ordinary call: end it if it's still running, replace its first result in `messages` with one final result containing only the `tool_reference` blocks, and remove its late results. Drop any `user` message left empty, and add one if `messages` then end with Claude's response.

Your other calls can remain async, and the wait tool stays in `tools`. The edit invalidates the prompt cache from the first edited message on.